A coworking-space helpdesk bot retries every failed disconnection forever, and its logs fill with entries like `[object Object]`. Some refusals from the revocation endpoint of Claude Platform OAuth (in beta, so subject to change) carry only an HTTP status. The body might not be JSON, and when it is, `error` is an object rather than a string. The status decides the next step.

A `400` of this kind means that a parameter is longer than its limit: correct it and don't retry. A `429` means that too many failed requests came from the bot's IP address, so retry with backoff. A `500` means that `auth.claude.com` failed to process the request: retry with backoff, and contact support or the account team if it keeps happening. A `501` means that Anthropic turned the endpoint off: don't retry, and contact support or the account team.